A pydantic `.parse_obj` call, a `urllib.parse` import and a `temperature` variable for a thermostat can all match the searches used to upgrade the `anthropic` Python SDK from 0.x to 1.x, yet none of them should change. Vendored third-party code and installed packages are off limits as well. The edits belong in SDK call sites, in tests (which must still test something meaningful), and in docs, README snippets and notebooks within scope. Telling these groups apart is why every hit is classified before editing starts.